**Q: I'm SSH'd into a remote box with no browser. How do I authorize an MCP server for Claude Code from there?**

Add `--no-browser` to the login command. `claude mcp login <name>` runs the OAuth flow for a configured Model Context Protocol (MCP) server, and with this flag Claude Code prints the authorization URL instead of opening a browser:

```bash
claude mcp login sentry --no-browser
```

If the server uses HTTP or SSE, finish by pasting the redirect URL back at the prompt in your terminal. That paste-back step is the procedure for HTTP and SSE servers; claude.ai connector servers, which `claude mcp login` also supports, have their own authorization steps.